**400 Bad Request from a FHIR transaction**

A 400 Bad Request in reply to a FHIR transaction Bundle means the whole transaction was rolled back, in the account given by Anthropic's `fhir-developer` skill from the Claude for Healthcare plugin. To find the cause, a client reads the reported issue. For an Observation lacking its status, the example issue has severity `error` and code `required`, explains itself in `diagnostics`, and points to the offending entry through `expression`. The resource carrying that issue is an OperationOutcome.

```json
"diagnostics": "Observation.status is required",
"expression": ["Bundle.entry[1].resource"]
```